`--workspace-id` is a global flag of the `ant` CLI, Anthropic's command-line tool. It sets the `anthropic-workspace-id` header. The flag was added in version 1.13.0, released on 2026-06-30, which also added API support for the `claude-sonnet-5` model. The flag is written as follows:

```
--workspace-id
```